**Penalties for breaking the anthropic-sdk-rust Code of Conduct? And are maintainers exempt?**

Three possible consequences are set out in the Code of Conduct of the Anthropic SDK for Rust, kept in the anthropics/anthropic-sdk-rust repository. A participant who violates it may be warned, temporarily banned, or permanently removed from project participation. The project maintainers determine which of these applies. Maintainers are not exempt: the document says that those "who do not follow or enforce this Code of Conduct may face the same consequences." For a maintainer, then, failing to enforce the rules can bring a warning, a temporary ban or permanent removal, just as breaking them can.